Claude Academy's sample prompt for a volunteer management system closes with program specifics and style requirements. The specifics tell Claude that volunteers range from college students to retirees, that most commit 2-4 hours per week, that all roles require background checks and role-specific training, and that the program serves 200 students across 3 schools. The style requirements ask for clear formatting, a warm but professional tone, and documents detailed enough to use immediately without extensive revision.